# Questions about permissions for installed Claude artifact apps

These answers concern the beta on Claude Team and Enterprise plans that lets users install artifacts as apps. The settings named here are in Organization settings > Artifacts.

**Which setting lets an app show notifications or sit in the menu bar?**
That is App permissions. With it on, an app can ask for notifications, keyboard shortcuts, a menu bar or system tray item, and floating over other windows. Team plans have it on by default and Enterprise plans have it off, and it needs Install as app to be on.

**Does App permissions also let an app change files?**
No. Running programs and reading, changing, or deleting files without asking each time fall under Full access to the computer. That setting also depends on Install as app, and it starts off on both plans. K-12 organizations can't turn it on.

**A user belongs to two organizations. Why can't one of their apps get permissions?**
Check which organization owns the app. When it belongs to another of the user's organizations, neither app permissions nor full access is available until the user selects the owning organization and installs the app again. Any app permissions allowed earlier can stay until the app's next version.

**Can an admin find out who granted full access to an app?**
Not through the Compliance API, which doesn't log permission answers. Installs, an app's activity on the computer, and changes to Install as app, App permissions, or Full access to the computer aren't logged either. What does appear is the opening of an app and access checks, logged as artifact views.